**Perseus Vault: A Local Memory Layer for Claude**

Perseus Vault — Persistent Memory for Claude is a plugin listed on the Claude marketplace at claude.com. Its purpose is to give Claude durable memory, meaning memory that carries over from one session to the next. The listing describes it as persistent, deterministic memory for AI agents and sums up its position in four words: "They guess, we remember."

*Architecture.* The whole product ships as one Rust binary, and its database is SQLite, embedded rather than run as a separate service. Docker, Postgres and the cloud are all unnecessary. The listing's own terms for this arrangement are "local-first" and "zero cloud dependencies."

*Interface.* An agent reaches the memory through MCP (Model Context Protocol) tools, the operations that a host application makes available for the agent to call. Perseus Vault supplies 122 canonical MCP tools, spread over five areas:

- entity storage, where entities are the items kept in memory
- hybrid search, which pairs FTS5 full-text search with dense vector search
- knowledge-graph traversal
- a journal audit trail
- state management

Among the operations these tools cover are remembering, recalling, searching and linking entities, along with a journal that the listing calls bi-temporal.

*Lifecycle.* Entities in Perseus Vault follow a lifecycle. The listing presents this as part of an "agent-first design" and names three elements of it: Ebbinghaus decay, auto-promotion and archiving.